A regional bank's chief operating officer keeps hearing at board meetings that larger institutions are changing how they work with AI. She wants to hear it from people inside those firms, and her calendar leaves no room for a scheduled live event.

Anthropic's webinar "Advancing Claude for Financial Services" covers that subject. It is about how leading financial services institutions are transforming their operations with Claude, and in it financial services industry leaders speak directly about how they are driving AI transformation at scale. The webinar is offered on demand, so she can watch it at a time of her choosing. It is listed on claude.com at https://claude.com/resources/webinars/claude-for-financial-services.